**I'm copying the theme-factory skill's Ocean Depths look into my slide template. What are all the colors and their hex codes?**

There are four colors in the Ocean Depths palette, as listed in `skills/theme-factory/themes/ocean-depths.md` in Anthropic's `anthropics/skills` repository:

- **Deep Navy**: `#1a2332`
- **Teal**: `#2d8b8b`
- **Seafoam**: `#a8dadc`
- **Cream**: `#f1faee`

The file pairs every color with a role. Deep Navy is the primary background, Teal and Seafoam are the two accents, and Cream covers text and light backgrounds. Copying those four hex values gives your template the complete palette of the theme.